**Telling events from control messages at an MCP webhook endpoint**

Not every POST arriving at a callback URL describes an upstream event. A receiver built for webhook delivery in the MCP Events extension (SEP-3415, a Final proposal created 2026-10-05) sorts incoming bodies with one check: whether a `type` field exists at the top level. If it is absent, the body is an `EventOccurrence` with `eventId` and `data`. If it is present, those two fields are replaced by the discriminator, whose value is `gap`, `terminated` or `verification`. Messages of this second kind are called control envelopes.